**No tax ID box on the Claude Team signup screen. Did I miss it?**

You may not have reached it yet, or it may not apply to you. In the Claude Team plan signup, the Tax or VAT ID field shows up after you enter your address information, and only if that address is eligible for tax purposes. Fill in the address first and then look for the field. When it does appear, it is optional, so the form is offering it to you and not demanding it. If you do type in an ID, enter it correctly so that you can proceed with the signup.